Every Friday, a developer at a hiking-trail guide company added up token counts from her own logs in a spreadsheet. One API key powered trail descriptions, another powered gear suggestions, and she wanted to know how much each consumed in tokens and in money.

That manual tally became unnecessary on June 27, 2024, when the Developer Console gained Usage and Cost tabs. They let developers view Claude API usage and billing broken down three ways: by dollar amount, by token count, and by API key. Because her two features already used separate keys, the breakdown by key matched the question she was asking.

To check the figures, she opened the Usage tab at console.anthropic.com/settings/usage and the Cost tab at console.anthropic.com/settings/cost, and read the token counts and dollar amounts there.